Dmitri, a network administrator, keeps a chart of which ports each outbound traffic rule covers. One newly added rule shows exactly 100 ports in his chart, while the teammate who configured it remembers entering more.

Both can be right. Dmitri fills the chart from the Claude Compliance API's `ccr_agent_proxy_rule_created` activity, returned by `GET /v1/compliance/activities`. That activity records the creation of an agent proxy rule, which decides what happens to a session's matching outbound requests. Its `ports` array lists the TCP ports the rule matches, such as 443, but includes at most 100 entries. A separate boolean, `ports_truncated`, indicates when the configured set is larger than the list.

His import should read `ports_truncated` alongside `ports` and mark the row as incomplete whenever it is true, instead of treating the 100 entries as the whole configuration.